One Claude Managed Agents run may need a different model, system prompt or tool set from what its stored agent defines. A session can replace the agent's `model`, `system` or `tools` for itself alone, so the difference is limited to that single session. This is done when the session is created (`client.beta.sessions.create` in the Python SDK), by giving the `agent` parameter in the form named `agent_with_overrides`.